**Reply to a support lead: what a tenant role can and cannot do**

Hi Marta,

You asked why our tenant roles on Claude Platform on AWS use a hand-written IAM policy. AWS ships five managed ones: `AnthropicFullAccess`, `AnthropicReadOnlyAccess`, `AnthropicInferenceAccess`, `AnthropicLimitedAccess` and `AnthropicSelfHostedEnvironmentAccess`. Each applies to `Resource: "*"`, so none keeps a role inside one workspace. That takes a custom policy with the workspace ARN as its `Resource`. Ours has two statements:

```json
[
  {
    "Effect": "Allow",
    "Action": "aws-external-anthropic:*",
    "Resource": "arn:aws:aws-external-anthropic:us-west-2:123456789012:workspace/wrkspc_01AbCdEf23GhIj"
  },
  {
    "Effect": "Allow",
    "Action": "aws-external-anthropic:CallWithBearerToken",
    "Resource": "*"
  }
]
```

The second lets the role sign in with an API key. Roles that use only SigV4 omit it.

For your ticket triage, these refusals are expected:

- Creating or listing workspaces. `CreateWorkspace` and `ListWorkspaces` are account-scoped, and the ARN filters them out silently.
- The encryption key actions and the account-scoped telemetry destination actions, which are dropped for the same reason.
- Opening the Claude Console. That needs `AssumeConsole`, which does not bind to a workspace ARN, so the first statement does not cover it. Please don't request it: a role limited to one workspace should not hold it.

Two operations still succeed. Through `UpdateWorkspace`, the role can attach an encryption key to its own workspace, provided the key was registered already. And when it has the ID of a telemetry destination, it can add its workspace to that destination or remove it.

Daniel